**Q: Mixed fleet: Macs, Linux boxes, some on a bootstrap server. What file do I feed the Enterprise Admin Console to import our Claude Desktop config?**

The console accepts JSON, `.reg` files, `.mobileconfig` profiles, and XML `.plist` files. Take the file from wherever your configuration lives now:

- **macOS:** the `.mobileconfig` profile or XML `.plist` your MDM deploys. If the profile is signed or the `.plist` is binary, the console displays the command to convert it.
- **Linux:** `/etc/claude-desktop/managed-settings.json`.
- **Bootstrap server:** the JSON the server returns.

Writing the JSON by hand also works. Place the keys at the top level and spell them exactly as Claude Desktop's configuration reference does.